**We're short on Claude Enterprise seats. If I script removal of people who've left, do we get their seats back? And can I delete by email?**

You get the seat back: when a member is removed, their seat, if they had one, returns to the pool. The removal endpoint takes a user ID, though, so it's two Admin API steps. First find the member by email, which needs `read:members`. In Python:

```python
client = anthropic.Anthropic()

users = client.organization.users.list(email="departing@example.com")

for user in users:
    print(f"{user.id}: {user.email} ({user.role})")
```

Then send `DELETE /v1/organizations/users/{user_id}` with the `id` from that response, using a key with `write:members`. Members who hold administrative roles can't be removed through the API.